**Q: How do I show my own camera feed in a React component with the Zoom Video SDK for Web?**

The React pattern in the partner-built Zoom plugin's Video SDK Web reference (anthropics/knowledge-work-plugins) does it in a `useEffect` that depends on `[isVideoOn, stream, currentUserId]`. These are your video-on flag, the SDK media stream and your own user ID. Only when all three are set does the effect attach your video at `VideoQuality.Video_360P` and append the returned element to the container held in `containerRef`:

```typescript
useEffect(() => {
  if (isVideoOn && stream && currentUserId) {
    const attach = async () => {
      const element = await stream.attachVideo(currentUserId, VideoQuality.Video_360P);
      containerRef.current?.appendChild(element);
    };
    attach();
  }
}, [isVideoOn, stream, currentUserId]);
```

Other participants' videos are handled in a separate effect.